A PHP developer who lists resources from the Claude API gets the results split into pages, because the API's list methods are paginated. Writing a loop that requests page two, then page three, is unnecessary with the Anthropic PHP SDK. Each list response that the library returns carries an auto-paginating iterator, which fetches the following pages itself.

```php
$client = new Client();

$batches = $client->beta->messages->batches->list(limit: 20);

foreach ($batches->pagingEachItem() as $batch) {
    echo $batch->id, PHP_EOL;
}
```